**Briefing for a cell biology group: native parser coverage**

*Subject:* the instrument-data-to-allotrope skill, which ships in the Bio-Research plugin of Anthropic's knowledge-work-plugins GitHub repository and converts instrument files to Allotrope format. This briefing summarizes four of its instrument categories. Names in code type are Vendor enum values, which identify native parsers in the allotropy library.

*Counting cells.* Five instruments from three makers are listed. Beckman Coulter has two: Vi-CELL BLU, read from .csv as `BECKMAN_VI_CELL_BLU`, and Vi-CELL XR, read from .txt, .xls or .xlsx as `BECKMAN_VI_CELL_XR`. ChemoMetec also has two, both .xlsx: NucleoView NC-200 (`CHEMOMETEC_NUCLEOVIEW`) and NC-View (`CHEMOMETEC_NC_VIEW`). Revvity Matrix completes the group with .csv files under `REVVITY_MATRIX`.

*Flow cytometry.* BD Biosciences FACSDiva data is parsed from .xml with `BD_BIOSCIENCES_FACSDIVA`, and FlowJo data from .wsp with `FLOWJO`.

*Solution analysis.* The skill places Roche Cedex BioHT (.xlsx, `ROCHE_CEDEX_BIOHT`) and Beckman Coulter Biomek (.csv, `BECKMAN_COULTER_BIOMEK`) in this category.

*ELISA and immunoassay.* MSD Discovery Workbench exports are .txt files handled by `MSD_WORKBENCH`, and MSD Methodical Mind exports are .xlsx files handled by `METHODICAL_MIND`, an enum with no MSD prefix. Two further entries are repeated from the skill's plate reader category: Molecular Devices SoftMax Pro, .txt, under `MOLDEV_SOFTMAX_PRO`, and BMG MARS, .csv or .txt, under `BMG_MARS`.

*Point to note.* Beckman Coulter's prefix varies across these entries. The two cell counters begin with `BECKMAN_VI_CELL`, whereas Biomek begins with `BECKMAN_COULTER`.